`Thinking = new ThinkingConfigAdaptive { Display = Display.Summarized }` is the line that sets adaptive thinking on `MessageCreateParams` in the Anthropic C# SDK. Adaptive thinking lets Claude 4.6+ models decide when and how much to think. The variant object is assigned as it is, without a wrapper, since `ThinkingConfigParam?` converts implicitly from the concrete variant classes.

```csharp
using Anthropic.Models.Messages;

var response = await client.Messages.Create(new MessageCreateParams
{
    Model = "claude-opus-5-6",
    MaxTokens = 16000,
    Thinking = new ThinkingConfigAdaptive { Display = Display.Summarized },
    Messages = [new UserMessageParam { Content = "Solve: 27 * 453" }],
});
```